**Q: After adding summaries to my index, how do I tell whether search improved versus the final answers improving?**

Measure them separately, as the Claude Cookbook retrieval augmented generation (RAG) guide, published July 2, 2024, does for Level 2 summary indexing. Its Python code creates and loads the database, then runs two evaluation functions over the question set `eval_data`. `evaluate_retrieval` scores the retriever `retrieve_level_two` on precision, recall, mean reciprocal rank (MRR) and F1. `evaluate_end_to_end` scores the accuracy of answers from `answer_query_level_two`.

```python
level_two_db = SummaryIndexedVectorDB("anthropic_docs_v2")
level_two_db.load_data("data/anthropic_summary_indexed_docs.json")

avg_precision, avg_recall, avg_mrr, f1, precisions, recalls, mrrs = evaluate_retrieval(
    retrieve_level_two, eval_data, level_two_db
)
e2e_accuracy, e2e_results = evaluate_end_to_end(answer_query_level_two, level_two_db, eval_data)
```

These evaluations can take a while, and a full run may hit rate limits depending on your usage tier. Consider skipping the full end-to-end evaluation to conserve tokens.